**Decision guide: what changes a customer's standing under Enterprise Frontier Safeguards**

Platforms that provide Enterprise Frontier Safeguards (EFS) work with three separate things: the eligibility list, the eligibility mark they set for a customer, and Anthropic's approval. Each one calls for a different decision.

**You are about to mark a new customer.** Check whether a new version of the eligibility list exists, and use the newest version for any customer you haven't marked yet.

**An existing customer has dropped off the list.** A customer who was eligible when you first served them with EFS remains eligible after leaving the list, unless Anthropic tells you otherwise.

**You removed a customer's eligibility mark.** Expect `programs.efs` on their user profile to be `null`. Python and Rust show `None`, Ruby shows `nil`, and Java shows `Optional.empty()`. The same empty value without a removal on your side is a problem to pursue under "A customer has no status".

**Anthropic withdraws approval.** This can happen after onboarding, and Anthropic can then refuse that customer's requests in a workspace with EFS on. Checking status regularly lets you see the change before failed requests tell you about it.

**The customer asks where to get answers.** The Enterprise Frontier Safeguards FAQ does not address a company that receives EFS through a platform like yours. You remain the customer's contact for Safety Cases, including when the customer holds their own bucket and reviews those cases themselves.